Sanjay, who handles IT for a property management company, asked staff to run `Add-AppxPackage` on the Claude package from their standard accounts. Windows refused the install with error 0x80073D28.

Claude Desktop for Windows includes a background service that runs Cowork's virtual machine, and Windows registers that service only when Claude is installed with administrator privileges. The MSIX package never installs without its Cowork service: it registers completely or the install fails. A per-user deployment therefore gets refused with 0x80073D28, whether it is `Add-AppxPackage` run without administrator rights or an Intune line-of-business app assigned to users.

Sanjay can run Claude Setup (ClaudeSetup.exe) with administrator approval on the device, or provision Claude machine-wide in system context:

```powershell
Add-AppxProvisionedPackage -Online -PackagePath "Claude.msix" -SkipLicense -Regions "all"
```